**Aligning email mappings when Okta has more than one Claude app**

An admin who corrects the email attribute in one Okta app for Claude may not be finished. Alignment between the email that SCIM provisioning sends and the email that SSO sends has to hold in every app that serves Claude. For Enterprise plans and Console organizations using SCIM, check whether a second app exists, because some organizations run separate SAML and OIDC apps and need matching attributes in both.